A Claude Code agent proxy rule can take a session's allowed outbound requests and send them to a chosen server instead of the host named in each request. That server is called an agent proxy destination, and each one belongs to an agent proxy profile. When a destination is added, the Compliance API feed at GET `/v1/compliance/activities` shows the new destination's ID in `destination_id` (for example "apd_01HX...") and its owning profile's ID in `profile_id` (for example "capp_01HX..."). The activity type to look for is `ccr_agent_proxy_destination_created`.